A new hire at a network equipment maker is told to automate support triage with Claude. He opens his editor, then realizes he has no idea why some tickets jump the line or who decides which engineer gets them.

Ticket routing with Claude starts before the prompt, with an investigation of how the support team routes tickets today. He should ask:

- Which criteria determine the SLA (service level agreement) or service offering that applies?
- Does routing pick a support tier or a product specialist?
- Which automated rules or workflows already exist, and when do they fail?
- What happens to edge cases and ambiguous tickets?
- How does the team set priorities?

The answers matter because the more he knows about how humans handle particular cases, the better he can work with Claude on the task.